**Getting a tool call or structured result from Claude Fable 5.2**

When you want Claude Fable 5.2 to call a tool, tell it so in an explicit instruction, define the tools with `strict: true`, and set `tool_choice` to `auto`. JSON outputs are the alternative. With customer-managed encryption keys, both strict tools and JSON outputs are unavailable for this model, which leaves `auto`, the instruction, and tool input validation in your code. These patterns take the place of forced tool choice, the `any` and `tool` values of `tool_choice`, which `claude-fable-5-2` rejects with a 400 error on the Messages API.